Between 2 and 4 GB of RAM and 1 to 2 CPU cores is the recommended allocation for each Zoom meeting bot. Every meeting needs a bot instance of its own, a one-to-one rule attributed to an SDK limitation, and the suggested container setup is Kubernetes running one pod for every bot. These figures and recommendations come from the meeting-bots guide of the partner-built Zoom plugin in the anthropics/knowledge-work-plugins repository.